Five title cues send a document to the SaaS review path in Anthropic's Commercial Counsel plugin: Subscription, SaaS, Cloud Services, an Order Form with auto-renewal, and a Software License with recurring fees. The last two carry conditions, since the order form must auto-renew and the license must have recurring fees. Under the routing table of `/commercial-legal:review`, any of these goes to saas-msa-review, which is applied as an overlay on vendor-agreement-review.